**Editing a first-party plugin's description in claude-for-legal**

Rewording the description of a first-party plugin in `claude-for-legal` takes two edits, because the text is recorded in two places that should agree exactly. The same field-for-field match is expected for the plugin's `name` and `author`. One copy lives in the plugin's own manifest, `.claude-plugin/plugin.json`, and the other lives in that plugin's entry in the repository-wide manifest, `marketplace.json`.